**I've got a reference number from our ERP but honestly can't remember if it's an invoice or a bill. Will the TRES skill still find it?**

The skill is written to try both. In Branch B of tres-invoice-bill-matching (TRES Finance plugin for Claude Code), the path taken when you start from an invoice or bill ID or number, Claude resolves your identifier by querying `erpInvoices` first and then `erpBills` if it turns out not to be an invoice. The order is reversed if you said "bill". Should the lookup by `id` return nothing, the skill has Claude retry with `freeText: $userInput`, passing what you typed as a text search.